A software architect notices that her coding assistant reads source files but never sees what happens when the program runs. She is considering a design that shows it both, and asks what this would demand of the model underneath.

Anything made that choice, according to Anthropic's case study on the startup. Anything's architecture gives its product-building agent full visibility into the user's stack, including runtime behavior (how the software acts while running) and not just the codebase.

The case study names three things this design requires of a model: strong tool calling, reliable reasoning across many steps, and consistent coding quality. It also notes that Anything's model evaluation went beyond raw generation quality. Anything chose Claude for this architecture and built the agent with the Claude Agent SDK.